A travel company writes its Slack assistant's guidance in Japanese. The editor's counter shows well under 10,000 characters, but saving fails with `400`. Another save, pasted from a word processor, fails the same way despite being short.

Both failures match the validation on Bundle instructions in the Claude Tag API (beta, Claude Enterprise organizations only). Sending `instructions` to Update Bundle returns `400` when the text:

- is longer than 10,000 bytes of UTF-8, counted in bytes and not characters
- isn't empty but has no visible character, such as white space only
- holds hidden characters, such as control characters, directional formatting characters, or runs of invisible characters

The editor should measure the encoded size, which in Python is:

```python
too_long = len(text.encode("utf-8")) > 10_000
```

For the short pasted text, the developer should look for hidden characters and remove them.